**`input_tokens` versus `gen_ai.usage.input_tokens`**

On Claude Code's `claude_code.llm_request` span (beta tracing), `input_tokens` leaves out tokens read from or written to the prompt cache. Those appear separately in `cache_read_tokens` and `cache_creation_tokens`. `gen_ai.usage.input_tokens` counts differently: it includes cache reads and writes. It requires Claude Code v2.1.331 or later, as do `gen_ai.usage.output_tokens`, `gen_ai.usage.cache_read.input_tokens`, and `gen_ai.usage.cache_write.input_tokens`.